**Claude asked for data, and now the code has to fetch it**

Aiko's greenhouse app defines a tool that reads a sensor. Her first Claude API call came back without an answer, with the stop reason `tool_use`, and she isn't sure what to do with it.

That stop reason means Claude is requesting a tool she defined. Her code goes through `response.content` and picks each block whose `type` is `"tool_use"`. It runs the tool with `block.name` and `block.input`, then wraps the output in a `tool_result` whose `tool_use_id` is `block.id`. With the Anthropic Python SDK, where `run_tool` is her own function:

```python
tool_results = []
for block in response.content:
    if block.type == "tool_use":
        result = run_tool(block.name, block.input)
        tool_results.append(
            {
                "type": "tool_result",
                "tool_use_id": block.id,
                "content": result,
            }
        )
```

Claude's reply and these results then go into `messages` for the next call.